`showThinkingSummaries` is a Claude Code setting in settings.json that restores thinking summaries when set to `true`. It matters because version 2.1.89 (April 1, 2026) stopped generating those summaries by default in interactive sessions.

```json
{ "showThinkingSummaries": true }
```